An MCP tunnel on Claude Platform connects a workspace to private Model Context Protocol (MCP) servers that run inside your own network. Once the tunnel is deployed, those servers can be called in two ways: from Claude Managed Agents or from the Messages API. The feature is a research preview on the Claude API.